# Lab exercise: pick a valid new cap from a usage snapshot

**Setup.** A Claude Managed Agents session (beta, header `managed-agents-2026-04-01`) was created with `max_list_cost` of `"50"`, meaning 50 US cents. List cost is the session's consumption priced at public list rates. The stream has just delivered `session.status_idle` with `stop_reason` `budget_reached`.

**Step 1: find the spend.** Look one event back. A session always emits `session.usage` immediately before going idle, for any stop reason, and the events list holds it too. The session object offers the same comparison through `budget` and `usage.list_cost`. Suppose the list cost reads `"53"`. A figure above the cap is expected, because the request that crossed the line ran to completion before the pause.

**Step 2: judge three candidates.**

- `"51"` is the old cap plus a cent. It is below consumption, so the update fails with a 400 error: `budget.max_list_cost must be greater than the session's consumed list cost`.
- `"53"` matches the reported figure. Reported values are rounded to the nearest cent and may be a fraction under the exact cost that the check uses, so this amount can fail with the same error.
- `"54"` is one cent above the reported figure, the smallest step the guidance recommends.

**Step 3: apply a working amount.** One extra cent leaves little room, so this Python call sets $1.25:

```python
updated_session = client.beta.sessions.update(
    session.id,
    budget={
        "type": "limit",
        "max_list_cost": {"amount": "125", "currency": "USD"},
    },
)
```

**Extension.** Can a `"125"` cap be cut to `"100"` while the reported cost is `"60"`? It can, because lowering is permitted whenever the new value stays strictly above the consumed list cost.